Which workspaces can still use an encryption key that organization webhooks (beta) reported as failed or recovered? The Claude API event names no workspace, so you test them yourself. Each workspace tied to the customer-managed key gets its own Messages API request, made with an API key able to act there. To find those workspaces, list your organization's workspaces with `include_default=true` and match the key's ID against the field `external_key_id`.